**Can a chat change a project's files?**

A user who asks Claude in a Chat conversation to overwrite a file in one of a project's folders won't see that file change. In Claude Desktop on third-party (3P), what Claude creates in a chat is kept in that conversation's own `outputs/` directory. The rule behind this behavior is that Chat treats project folders as read-only.